A junior DevOps engineer has been told to set up Anthropic's security checks for her team by Friday, both on developers' machines and on incoming changes. These are two separate steps for the Claude Security plugin for Claude Code. To install the plugin, she runs this command inside Claude Code, as the Claude Security plugin docs show:

```
/plugin install claude-security@claude-plugins-official
```

For pull request review, announced in beta on Nov 24, 2026, she adds the workflow file to the team's repository, because that review runs through the plugin's GitHub Action. Before adding it, she confirms Anthropic's condition that everyone who can push to the repository is trusted. She also confirms that the job has a GitHub-hosted Linux runner on GitHub.com and Claude API access or a third-party provider.